Level designers at a mobile puzzle studio use a generator whose main model asks another model for guidance on tricky layouts. On Claude Opus 4.8, the app printed that guidance as "mentor tips" under each draft level.

The mechanism is the advisor tool, which is in beta. The executor is the model doing the work, and the advisor is the model it consults. A Claude Opus 4.8 executor can pair with an advisor that returns plaintext advice, such as Claude Opus 4.8.

A Claude Fable 5.2 executor accepts only Claude Fable 5.2 or Claude Mythos 5.2 as advisor, and any other returns a 400 error. Both send the advice encrypted, as an `advisor_redacted_result` block whose text the client can't read. The studio must remove the code that reads the advice, along with the tips panel it feeds.